# Reference: fields and beta headers to retire before calling Claude Fable 5.2

Messages API code written for older Claude Opus models carries settings that have to go before it targets `claude-fable-5-2`. The rows below stack. Find every row whose range includes the model in use and apply all of them, so code on Claude Opus 4.5 takes the 4.7, 4.6 and 4.5 rows.

| Current model | Retire | Use instead |
|---|---|---|
| Opus 4.7 or earlier | Any context-window beta header | Nothing |
| Opus 4.7 or earlier | Rebuilding the history to update instructions | A mid-conversation system message |
| Opus 4.6 or earlier | `temperature`, `top_p`, `top_k` | Nothing |
| Opus 4.6 or earlier | `thinking: {type: "enabled", budget_tokens: N}` | A chosen effort level |
| Opus 4.5 or earlier | `output_format` | `output_config.format` |
| Opus 4.5 or earlier | `effort-2025-11-24`, `interleaved-thinking-2025-05-14` | Nothing |
| Opus 4.5 or earlier | `fine-grained-tool-streaming-2025-05-14` | Fine-grained streaming turned on per user-defined tool that needs it |
| Opus 4.1 or earlier | `token-efficient-tools-2025-02-19`, `output-128k-2025-02-19` | Nothing |

Two rows need a note. The fixed thinking budget is manual extended thinking, which returns a 400 error on Claude Fable 5.2; the effort parameter controls thinking depth there.

The `output_format` row has an exception. An organization that uses customer-managed encryption keys sends neither the old field nor the new one, and validates the JSON in its own code. For everyone else, the SDK spelling varies: `output_config.format_` in Ruby, `outputConfig.format` in Java and PHP, and `OutputConfig.Format` in C# and Go.

This table lists removals and swaps only. The same migration also includes prompt, tool and parsing changes.